**Briefing: Claude Compliance API passes 100 integrations**

Anthropic announced in its Claude changelog, in an entry titled "Over 100 Claude Compliance API integrations," that Claude data can now be sent to over 100 security and compliance tools. The change is addressed to IT and security teams on two offerings, Claude Enterprise and the Claude Platform, and the entry is tagged for the Enterprise and API account types. The tools in question are ones that these teams already use.

According to Anthropic, the integrated tools cover eight areas:

- data loss prevention (DLP)
- SASE
- data security
- SIEM and security operations
- identity
- eDiscovery
- AI security posture management
- AI observability and telemetry

Availability on Claude Enterprise depends on two conditions. The organization's Primary Owner has to turn on the Claude Compliance API, and the tool has to be connected. With both in place, Claude can make two kinds of data available to that tool: conversation content and activity events. An Enterprise team that wants Claude data in its DLP or eDiscovery tool therefore needs the Primary Owner's action as well as the connection to the tool itself.